Two kinds of default can stand behind a Slack channel's setting in Claude Tag, and the beta API reports them separately in the channel's `sources` object. If the organization's own Slack defaults supply the value, the source type is `slack_default`. If no settings level (channel, workspace, Slack defaults or any other) sets a value and the built-in default takes effect, the source type is plain `default`, whose schema is named `BetaClaudeTagDefaultSettingSource`.